**I just installed Anthropic's regulatory-legal plugin, and before it even got to regulators it asked what kind of practice I work in. Why does it care?**

That question comes from the `/regulatory-legal:cold-start-interview` skill in Anthropic's claude-for-legal repository, and it is asked just before the skill builds your watchlist of regulators. It offers five answers: solo or small firm with no hierarchy, midsize or large firm, in-house, government or legal aid or clinic, and "My practice doesn't fit any of these." Your answer shapes two things: the gap-response process, meaning how the plugin handles gaps between new regulations and your policies, and the escalation entries that say who gets involved. The setting is then recorded in your practice profile under `## Who's using this`.